**Calibrating grader strictness: a textbook passage for Claude API evals**

In an eval, the grader maps a model's output to a score. It can err by rejecting right answers or by accepting wrong ones, and each error has its own remedy.

Exact-match and substring graders lean toward the first error. A correct value may arrive in different casing, with extra whitespace, as `4.0` where `4` was expected, with a unit or thousands separator, inside a markdown fence, or embedded in a sentence. The fix is to normalise the expected and the actual value alike, or to accept a small set of equivalent forms. This Python function covers casing, whitespace, separators and the decimal form; fences, units and surrounding sentences need further handling.

```python
def normalise(text):
    text = text.strip().lower().replace(",", "")
    try:
        return float(text)
    except ValueError:
        return " ".join(text.split())

def matches(expected, actual):
    return normalise(expected) == normalise(actual)
```

Test-based graders carry the opposite risk. If the tests are thin, an incorrect solution passes. The author detects this by composing an answer that is believable but deliberately wrong and verifying that the tests reject it.

A third problem concerns neither formatting nor test coverage: the grader may enforce something other than what the prompt requested. If the prompt says "at least X" and the code compares with `>` rather than `>=`, an answer of exactly X follows the instruction and still fails. If the prompt requests an explanation and the grader examines only the number, the explanation earns nothing. Such drift penalises instruction-following, and it is found by reading the prompt and the grader side by side.